Reading, renaming and deleting one Claude Enterprise group do not need three different URLs. The Admin API distinguishes the operations by method: `GET` to read, `POST` to rename, `DELETE` to delete. What the group allows depends on its origin. An identity provider owns any group whose `source_type` is `scim`, so such a group can be read but answers 400 to a rename or a deletion. The shared path for all three operations is `/v1/organizations/rbac_groups/{rbac_group_id}`.